# How to restrict built-in subagents in Claude Code

Interactive Claude Code sessions register the built-in subagents by default: Explore, Plan, general-purpose, and the helpers claude, statusline-setup, claude-code-guide and web-fetch. Claude starts them with the Agent tool when appropriate. They already inherit the parent conversation's permission rules, and most run with a restricted tool set. To limit them further, pick the control that matches your scope.

**Block one built-in subagent.** Add a deny rule for that specific subagent, and Claude can no longer start it with the Agent tool.

**Block the Agent tool itself.** Add the tool name `Agent` to the `permissions.deny` array. This is the wider option: Claude cannot use the tool to start built-in subagents or your custom ones.

**Remove only Explore and Plan.** Set this environment variable, which requires Claude Code v2.1.198 or later:

```text
CLAUDE_CODE_DISABLE_EXPLORE_PLAN_AGENTS=1
```

Claude then reads and explores files directly instead of delegating to those two.

**Supply only your own subagents.** In non-interactive mode and in the Agent SDK, this variable removes every built-in type:

```text
CLAUDE_AGENT_SDK_DISABLE_BUILTIN_AGENTS=1
```

**Check for a side effect.** The `subagent_type` parameter of an Agent tool call names the subagent to start. When a call leaves it out, `general-purpose` is the fallback. In a session that has no `general-purpose` subagent, such a call fails with `subagent_type is required`. Keep this in mind whenever a restriction leaves the session without that subagent.